Mr. Okafor's students know the routines of their OpenSciEd units, and he wants a supplementary lesson to feel familiar to them.

For teachers it treats as "OSE-confirmed" (showing signals of OpenSciEd use), the `k12-lesson-plan-creation` skill in Anthropic's anthropics/k12-teacher-skills repository prescribes OpenSciEd format and language throughout, on top of the grade-band structure:

- Learning targets read "Students will figure out…" or "Students will use [SEP] to [DCI/CCC]", where the placeholders stand for a science and engineering practice, a disciplinary core idea and a crosscutting concept.
- A driving question is posted and returned to at lesson close.
- Consensus model revision is the primary explanation-building move.
- A class tracking board or "what we know / what we're still figuring out" is updated each lesson.
- Claim–Evidence–Reasoning (CER) is the formative writing structure.